# Design note: where an MCP server runs decides how Claude connects to it

A team building a Model Context Protocol (MCP) server for use with Claude, outside the Connectors Directory, has to settle where it runs before choosing how people add it.

**The constraint on remote servers.** A remote server is added to Claude by its URL as a custom connector. The connection comes from Anthropic's infrastructure, so the requirement is that Claude can reach the server from the public internet on port 443. A server that only answers inside the office network doesn't meet that requirement as it stands.

**Option A: host it on the internet.** A connector by URL suits internet-hosted services and public APIs. If the server wraps that kind of service and is reachable on port 443, the URL route fits.

**Option B: keep it on the private network.** For a server on a private network that isn't open to the internet, an organization on an Enterprise plan can look at whether an MCP tunnel fits. The plan condition matters to the design: this suggestion is for Enterprise plans, so a team should confirm its plan before building around it.

**Option C: run it on each person's computer.** A desktop extension runs the MCP server locally through Claude Desktop. This form suits access to local files or tools, sensitive enterprise data, and work that needs offline capability.

**Applying the options.** A server that calls a public API points to Option A. One that reads files on the user's machine, or has to keep working offline, points to Option C. An internal service that stays on a private network leads an Enterprise organization to evaluate Option B.